**Where the username goes and where the password goes**

An IT administrator is connecting Claude Code sessions to an old ticketing system that logs in with a username and password. She plans to store `username:password` together in a file on the proxy's machine.

With the self-hosted Agent Proxy, she should use a Basic credential with a secret reference, meaning claude.ai holds `secret:<id>` and the proxy's secrets file entry names where the value is read. The stored value is the password alone.

She types the username into the claude.ai form as plain text. It must not be empty, and it must not contain a colon or a control character. The proxy joins the username and password with a colon and sends `Authorization: Basic`, so she does no joining herself.